**Q: Why did Jamf pick Amazon Bedrock for Claude API access?**

A: Jamf pointed to fit with what it already had. Amazon Bedrock is a platform for building generative AI applications and agents at production scale, and Jamf chose Claude on Amazon Bedrock as its API layer for embedded automation. In Anthropic's case study, Melissa Dunham, Jamf's Senior Director of Information Technology, gave the reasoning: "Bedrock fits naturally into our infrastructure and procurement frameworks: No new vendor relationships, no new procurement overhead, and it maps cleanly to our existing cloud security and compliance controls like SOC 2 and ISO-27001."